**How the Product Surface Shapes an Agent Skill's Runtime**

An Agent Skill is a package of instructions, metadata and optional resources such as scripts and templates that Claude uses automatically when a request calls for it. A Skill does not carry a fixed runtime with it. What its scripts can do depends on the product surface where it runs, and the three surfaces, claude.ai, the Claude API and Claude Code, differ in network access and package handling.

On claude.ai, connectivity is a matter of configuration. User or admin settings determine whether a Skill gets full network access, partial access or none, so the author of a Skill cannot know in advance which case applies.

The Claude API gives Skills no network access. A Skill cannot reach the internet or call an external API. It also cannot add packages while it executes, and it works only with the dependencies that come pre-installed. The documentation for the code execution tool lists those packages.

Claude Code sits at the other end. A Skill there has the same network access as any other program on the user's computer, which is full access. Because the machine belongs to the user, global package installation is discouraged. Skills should install packages only locally, so that they do not interfere with the rest of the computer.

These differences belong in the planning stage. A script that downloads data at run time works in Claude Code, may or may not work on claude.ai, and cannot work on the Claude API.